An aquarium's visitor Q&A kiosk validates each model reply against a strict record type in which every field is mandatory. During a trial of `claude-haiku-5-5` via the OpenAI Python SDK, validation fails on every reply, although the answers themselves look fine.

The trial goes through OpenAI SDK compatibility, the layer Anthropic offers for testing the Claude API with an OpenAI SDK. Seven response fields are always empty there:

- `usage.completion_tokens_details`
- `usage.prompt_tokens_details`
- `choices[].message.refusal`
- `choices[].message.audio`
- `logprobs`
- `service_tier`
- `system_fingerprint`

The record type should make those seven optional or drop them. Adjusting the request will not fill them in: the request fields `logprobs`, `top_logprobs`, `service_tier` and `audio` are ignored by the layer. The kiosk can keep requiring fully supported fields such as `id`, `model` and `choices[].message.content`.